How short can a prompt be and still be cached? For Claude Sonnet 5.5 the floor is 512 tokens, a limit known as the minimum cacheable prompt length. Developers planning to use prompt caching with `claude-sonnet-5-5` should compare the size of the prompt they want cached against 512 tokens, because anything smaller is below the cacheable length.